The setup guide for a shipping vendor's server tells Oskar, a logistics company's Claude administrator, that he must register an application with the vendor before any AI app can sign in.

This is the one case for "Your own OAuth client." When adding a custom connector (a link from Claude to a remote Model Context Protocol server) with the "OAuth" sign-in method, that option should be chosen only if the server's documentation says it requires a client you register yourself. Oskar enters the client ID, adds the client secret if the server issued one, and registers this redirect URL for the client:

```
https://claude.ai/api/mcp/auth_callback
```

Without such a requirement, the other choices are "Claude's OAuth client (CIMD)" and "Automatic registration (DCR)."